# Five wrong assumptions about self-hosted Claude Managed Agents

In self-hosted Claude Managed Agents, your organization runs the server, its database, the sandboxes, and the workers that execute the agent's shell and file tools. New operators often bring these beliefs with them.

**"Anthropic can look at our server log when something breaks."** Anthropic has no remote access to the server or to its log. Connections to the server come from your applications and your workers, and the server never connects to a worker.

**"The console page loaded without a password, so it's wide open."** The console, a webpage served by default on the API's address and port, asks nothing of anyone who can reach it and wants to load it. Doing anything in it requires signing in through your identity provider. You can also stop serving it.

**"A separate environment isolates risky work."** A deployment serves one tenant at one trust level, and its environments don't keep trust levels apart. The server API key reaches all of them. Any caller with a role can run sessions in every environment, using whatever network and files its workers can reach.

**"Roles restrict everything a user's agent does."** To separate callers in a deployment, you turn on single sign-on, map groups to the `developer` or `user` role, and reserve the server API key for administrators. Those roles limit only requests made with the caller's own token. Code that an agent runs can use any credential its sandbox holds to call the server.

**"Access tokens never land in a transcript."** An MCP server can put one into an answer such as a tool result, and the server doesn't always strip it. It then joins the session history and reaches the inference provider, workers, the database, its backups, and every reader of that session.